**Exporting a long Managed Agents session's history over HTTP. Will a single request necessarily hand me everything?**

Don't rely on it, because the events listing is paginated. In Claude Managed Agents, a GET on the session's events path polls its events, and adding a `page` query parameter fetches the next page. Below, `page_abc123` is an example value. Both calls use the common headers with the `managed-agents-2026-04-01` beta:

```bash
HEADERS=(
  -H "Content-Type: application/json"
  -H "x-api-key: $ANTHROPIC_API_KEY"
  -H "anthropic-version: 2026-10-21"
  -H "anthropic-beta: managed-agents-2026-04-01"
)

curl https://api.anthropic.com/v1/sessions/$SESSION_ID/events \
  "${HEADERS[@]}"

# Next page
curl "https://api.anthropic.com/v1/sessions/$SESSION_ID/events?page=page_abc123" \
  "${HEADERS[@]}"
```

An export script should therefore be written to request further pages after the first call.